**Q: My MCP App is just a small chart widget inside Claude. Do I really need to think about accessibility, and what's the bar?**

You do. An MCP App, the interactive interface that appears in a Claude conversation, must be usable by everyone. Cover these four points:

* Keep contrast high, with WCAG AA as the minimum level
* Let people operate the app with a keyboard
* Offer text alternatives for visual content, which includes your chart
* Test the app with assistive technologies

For your widget, that means any controls around the chart should be reachable by keyboard, and the information that the chart conveys should also be available as text.